**Q: I'm guessing the sample data for the MongoDB fraud-review agent cookbook ships as readable files in the repo, outside the helper package's own folder. Correct?**

Correct. The data is a plaintext fixture, meaning a prepared set of example data, and it sits in `../example_data/mongodb_on_cma/` relative to the `managed_agents/mongodb_on_cma` package in Anthropic's claude-cookbooks repository. The module that loads it is `seed.py`. Seeding the MongoDB Atlas collection is listed as part of the setup work of a different module, `tools.py`. Both belong to the boilerplate that the "Fraud Review Agent with MongoDB Atlas and Claude Managed Agents" notebook imports.